**So if I give Claude both MCP servers and skills, the idea is that it behaves more like a specialist in my field?**

That is Anthropic's claim. Its April 22, 2026 post "Building agents that reach production systems with MCP" says that combining MCP servers with skills "allows Claude to act more like a domain-specialist." The work is divided between the two. The tools come through MCP, the Model Context Protocol, which connects the agent to external systems and their data. The skills carry the procedural knowledge that lets Claude orchestrate workflows end to end with those tools. Anthropic makes this point while describing plugins, which bundle skills and MCP servers into a single distribution.